`CMA_LIMITS__MAX_ACTIVE_SESSIONS` corresponds to `limits.max_active_sessions`, a setting that a self-hosted Claude Managed Agents server applies only with `store.backend: memory`. It caps how many sessions run a turn at the same time. The default is `64`, and `0` removes the limit. A server with `store.backend: postgres` isn't governed by it. There, `scheduler.max_concurrent_turns` sets the most turns that one server runs at once.